**Checking whether a just-saved credential is live in Slack**

After connecting a credential in Claude Tag, an admin can tell from one line whether Claude can already use it. A credential active in every workspace and channel carries the text **On for all of Slack.** One that has no places yet reads **Not assigned yet. Choose where Claude can use it.**, and its places are chosen under **Assign access**. That line sits below the credential's name in the **Access from** table on the connector's page.